**Decision Guide: Backlog, Sprint Planning or Board in Canopy**

The Canopy build plan specifies three views for arranging issues in its JIRA-like app. The plan is the file `prompts/canopy/BUILD_PLAN.md` in Anthropic's GitHub repository anthropics/riv2025-long-horizon-coding-agent-demo, which is archived and no longer maintained.

**To group issues by priority, use the backlog view.** Its group-by dropdown has None, Epic, Assignee and Priority. The board's swimlane toggle lists only None, Assignee and Epic, and Priority appears on the board as a filter.

**To act on several issues at once, use the backlog view.** Bulk actions appear in its header when items are selected. The same header has a quick text filter, a create-issue button and a button that opens sprint planning mode.

**To see the backlog beside a sprint, use the sprint planning view.** It is a split view with the backlog on the left, the sprint on the right and a divider that can be resized. A tabbed view is the alternative for smaller screens. A dropdown picks the sprint being planned, a "Create Sprint" button is available, and the sprint can be edited inline. Its details are a name, dates and a goal.

**To see cards grouped by person or epic, use the board view.** Swimlanes divide the cards into horizontal groups, each with an issue count and its own collapse control. The plan includes an "Unassigned" or "No Epic" section among them.

**To narrow or enlarge the board, use its header.** A filter dropdown covers Assignee, Type, Priority and Label. An active sprint selector is present when there are multiple sprints, and the header also provides board settings and a fullscreen toggle.